**My key sets `user` fine. What more does `managed` need?**

*Our Enterprise Admin API key has `write:members`. Updating people to `user` works. We're about to move a department to `managed`, so is that scope enough?*

It is not. Assigning `managed` in a Claude Enterprise organization takes `write:rbac_groups` on top of `write:members`. The reason is that a managed member's permissions are granted by the custom roles attached to their groups. The extra scope applies both when you create an invite and when you update a role. With both scopes on the key, the Python SDK call is:

```python
client = anthropic.Anthropic()

user = client.organization.users.update("user_01AbCdEfGhIjKlMnOpQrSt", role="managed")
```

`user` and `managed` are the only two roles that the Admin API can assign in a Claude Enterprise organization.